**Q: Mine is a strategic review, not an investment thesis. I believe the competitive-analysis skill in anthropics/financial-services can drop the bull/base/bear scenarios for that. Correct?**

Correct. The scenario table is for investment contexts, and Claude skips it if Phase 1 scoping, the round of questions asked before any research or slide-building, established that it wasn't needed. When included, it gives a probability and a key driver for each of the bull, base and bear cases. The skill's sample base row reads 50% with "Current trajectory continues".

Three elements of the synthesis step (Step 9) stay required either way: durable advantages that are hard to replicate, mapped to moat categories; structural vulnerabilities that are hard to fix; and current state versus trajectory.